**Q: We're switching our Claude Code seats from API keys to Claude Enterprise. Does the Legacy ZDR arrangement we have for the Claude API follow along?**

Claude Enterprise usage falls under a different offering, named ZDR for Claude Code on Claude Enterprise. That zero data retention (ZDR) offering covers Claude Code only when Anthropic has enabled it for the organization. The Legacy ZDR arrangement is the one that covers Claude Code used with pay-as-you-go API keys from a Commercial organization.

The steps for requesting enablement, along with the features that get disabled, are at code.claude.com/docs/en/zero-data-retention. One exception to plan for: with metrics logging enabled in Claude Code, productivity data such as usage statistics is exempt from ZDR and may be retained.